**Team policy: which browser members our agents may have**

*Scope.* This policy covers services that use the browser use tool on the Claude API. We run the browser ourselves, because the tool is client-side and Claude only drives it. Services must use a supported model (Claude Opus 4.8 or later, Sonnet 5 or later, Haiku 5.5, or a Fable or Mythos model) and cannot be built on Managed Agents, where the tool is unavailable.

*Baseline.* Every service starts from the plain entry, sent with no `name` and no beta header:

```json
{"type": "browser_toolset_20260801"}
```

That entry gives Claude member tools, the individual actions in the toolset, including `navigate`, `read_page`, `left_click`, `type` and `screenshot`. It leaves `javascript_exec`, `file_upload`, `read_console` and `read_network` switched off.

*Adding `file_upload`, `read_console` or `read_network`.* The `configs` map on the entry turns a member on. The owner must show two things: our executor (the code that carries out Claude's calls) implements the member, and the task needs it. A service that attaches a receipt to a form would send:

```json
{"type": "browser_toolset_20260801", "configs": {"file_upload": {"enabled": true}}}
```

*Adding `javascript_exec`.* Both conditions above apply, along with a third. This member runs with the full privileges of the page, so the session must hold no credentials. A service that signs in to any account is refused. An approved service sends:

```json
{"type": "browser_toolset_20260801", "configs": {"javascript_exec": {"enabled": true}}}
```